**Reusing my deployment's event list for a one-off session: any catch?**

*I have a working scheduled deployment in Claude Managed Agents whose `initial_events` includes a `system.message`. For a manual test, I want to paste the same list into `sessions.create`.*

There is one catch, and it's that exact event. In Managed Agents (beta, `managed-agents-2026-04-01`), a deployment's `initial_events` accepts `system.message`, while a session's `initial_events` does not. Take it out of the list you pass when creating the session directly. In the deployment it can stay, as long as it sits beside at least one starting event, which is either a `user.message` or a `user.define_outcome`.